**Recognizing a citation from a custom content document**

Code that reads Claude API responses can tell which kind of document a citation came from by its `type`. Look in the `citations` array of a text block. In the Claude Cookbook's sample output, an entry there gives the quoted passage in `cited_text` and the document's name in `document_title`. Plain text documents yield `char_location` and PDFs yield `page_location`. When the cited document is a custom content document, one whose chunks the developer defined, the entry reads:

```json
"type": "content_block_location"
```